# Private key on one side, key set on the other

Testing an MCP gateway for self-hosted Claude Managed Agents involves both halves of the agent identity key. Agent tokens are short-lived JWTs that name an agent, and `cma-server check-gateway` sends the gateway a mix of valid and invalid ones.

**The operator's half.** The command is configured with the signing key through its own settings file. Build `check-gateway.yaml` from the server's `mcp` and `agent_identity` sections alone, adding `limits.mcp_call_timeout` if the server defines it. The copied `key_file` has to be edited to the key's path where the command runs, such as `./agent-identity/signing-key.pem`. When root owns that key, run the command under `sudo`:

```bash
sudo ./cma-server check-gateway -config check-gateway.yaml -agent agent_011CYm1BLqPXpQRk5khsSXrs \
  -url https://mcp-gateway.example.com/tickets
```

Replace the `-agent` value with the ID of an agent that your gateway permits.

**The gateway's half.** The gateway verifies signatures with published public keys. It finds them at `<issuer>/.well-known/jwks.json`, or at the `jwks_uri` URL if the server sets one. It reads `kid` from the token's header and uses the key carrying that ID. With an RSA key the algorithm is `RS256`.

**Where the halves meet.** Each request that the command sends produces one output line with the gateway's answer. The outcome follows:

| Outcome | Line starts with | Exit code |
|---|---|---|
| Pass | `check-gateway: PASS` | `0` |
| Fail | `check-gateway:`, saying what went wrong | `1` |

Both outcome lines share the `check-gateway:` prefix, so look for `PASS` or read the exit code to tell them apart.